Visibility into each Claude prompt written by an enterprise user, together with granular control over those prompts, is what Zscaler offers through its integration with the Claude Compliance API. Organizations looking for this prompt-level view should check which product they use. Claude Enterprise makes conversation content accessible through the Compliance API, whereas Claude Platform customers cannot retrieve prompts or model responses that way.